# Bond relative value analysis in the LSEG Financial Analytics Plugin

Relative value analysis asks whether a bond is rich or cheap, meaning expensive or inexpensive compared with the curves it is measured against. The LSEG Financial Analytics Plugin, a partner-built plugin in the anthropics/financial-services GitHub repository, handles this task with the `/analyze-bond-rv` command. The command works on one bond or several, and it brings together four kinds of evidence: pricing analytics, yield curve context, credit spread decomposition and rate shock scenarios.

Four families of LSEG tools supply that evidence, covering bond pricing, yield curves, credit curves and scenario analysis. Domain knowledge is kept elsewhere. For spread frameworks and for rich/cheap assessment, the command points to the plugin's `bond-relative-value` skill.

The workflow has six steps, and the middle four each call one tool:

1. Gather the bond identifiers from the user.
2. Price the bond or bonds with `bond_price`.
3. Get the risk-free yield curve with `interest_rate_curve`.
4. Get the credit spread curve with `credit_curve`.
5. Run scenario analysis with `yieldbook_scenario`.
6. Synthesize the report.

The finished output is arranged differently from the workflow. Although the rich/cheap assessment draws on the earlier steps, `/analyze-bond-rv` tells Claude to put it first, together with its supporting evidence. The spread decomposition and the scenario tables come after it.